**How to attribute a low eval score to the right layer**

A low score in an eval of a Claude-based system can come from the model or from the harness code around the call. Blaming the model for an infra error, a truncated response, a broken tool or a retry delay is called conflation. It happens whenever such an artifact shares a column with genuine model results, and it is the central failure mode of harness design. The steps below rule out three non-model layers before a result is accepted.

1. **Check the environment.** List what the failing cases require, then verify that each dependency is installed, each fixture exists and each service is reachable. When all variants fail a case because a package is absent, the score describes the environment. Mark any obstacle that the eval's author placed on purpose, so it is not confused with an accidental gap.

2. **Check the limits.** Find the longest prompt in the set and estimate the longest plausible correct answer. Compare both with the configured context window and `max_tokens`. A clipped response can look as if the model decided to stop, so confirm that these rows are reported as `status: truncated` and are not graded as wrong.

3. **Check the scaffold.** The scaffold is the tooling and control logic the model works within. Look for a tool the task needs but the agent lacks, a step budget that is too tight, a retry policy that quits early, and a template that loses context. Seen from outside, all four pass for weak capability.

4. **Vary one layer.** Where practical, rerun with the model unchanged and the scaffold altered, for example with a larger step budget. The reverse experiment, with the scaffold fixed and the model changed, serves the same purpose.